**How to set up Claude Cowork for an account brief**

These steps prepare Claude Cowork to write a one-page sales brief on a company, with Northwind as the example account.

1. **Add connectors.** A connector lets Claude work directly with one of your systems, and you add one for each tool you want Claude to use. For account research, connect Salesforce and Google Drive. Permissions and access stay under your control.

2. **Decide on Apollo.** This connector is optional. It brings in firmographics (descriptive data about the company), contacts and recent signals, so the brief can open with who is in the room.

3. **Set a working folder.** Drag the files you will use into one folder on your machine and point Claude at it. A folder named `Accounts / Northwind` might hold `last-call-notes.docx`, `northwind-10K-FY25.pdf` (the company's 10-K filing) and `account-plan.docx`. Claude reads from this folder and writes the finished brief back to it.

4. **Create a project if you do this regularly.** A project made from the working folder keeps your notes, instructions and memory attached.

5. **Send the prompt** with the working folder selected:

```
Build a one-page account brief on Northwind. Pull from Salesforce, recent news, the 10-K, their exec LinkedIn posts, and our last call notes. Cover what they do, what's changed in the last quarter, where we fit, and three openers for the first call. Save it to the account folder.
```

When Claude finishes, look for the brief in `Accounts / Northwind`, next to the call notes and the 10-K it drew on.